**Extending an onboarding script to register storage**

A script that onboards customers can't carry its credential over to bucket registration. Switch to the credential for storage requests at that point. The calls themselves are the Admin API steps for customer-owned storage, with one setting to include from the start: `user_profile_id`, holding the customer's user profile ID, which can't be filled in afterward. The request that registers the customer's bucket for Enterprise Frontier Safeguards (EFS) on Claude Platform is `POST /v1/organizations/external_storage`.